**Could we trial Access Transparency org-wide for a month and then disable it with an API call?**

You can't disable it that way: neither the API nor the Claude Console lets you turn Access Transparency off. Enabling it for the whole organization goes like this:

1. Request it from your Anthropic account representative.
2. Anthropic confirms that you meet the eligibility criteria and enables it at the organization level, which covers all workspaces.
3. `anthropic_access` activities, each recording a human view of your covered content by Anthropic personnel, arrive in your Compliance API Activity Feed under your existing Compliance Access Key.

If the Compliance API is off, turn it on and create a key to read the events.